A developer building an agent on the Claude Platform plans to add a dozen how-to guides and several tool connections. He asks which of these take up room in Claude's context from the start and which wait until they are needed.

The answer differs for skills and for Model Context Protocol (MCP). Skills are procedural knowledge that teaches Claude how to do something, and MCP servers connect Claude to external tools. According to Anthropic's December 19, 2025 article "Extending Claude's capabilities with skills and MCP servers," skills load on demand, when relevant, and this preserves context. MCP is always available once connected, and its definitions are loaded upfront.

For his design, guides packaged as skills enter the context only when a task makes them relevant. Each MCP server he connects is available at all times, with its definitions spending tokens from the beginning.